An evening student who works days as a bookkeeper has a contracts case assigned and is unsure what to type to start practicing for class questions. The cold-call-prep skill of the Law Student plugin (GitHub repository anthropics/claude-for-legal) accepts three kinds of argument, as its hint shows:

```
argument-hint: "[case name, or paste case text, or path to reading]"
```

He can therefore run `/law-student:cold-call-prep` followed by the name of the case, the pasted text of the case, or a path to the reading. The skill's description also lists when it is meant to be used: when the user says "prep for class tomorrow", "cold call [case]" or "what might [professor] ask on", or points at assigned reading. A cold-call is a professor's unannounced questioning of a student in class.